The kiosk software at a public aquarium adjusts each question before it reaches Claude and sometimes swaps the answer that comes back. Today that logic is pasted around every call, because the developer assumes that SDK hooks are read-only.

Middleware in the Anthropic SDK can do more than observe. This hook runs around the HTTP client, and each middleware may inspect or replace the request on the way out and the response on the way back. A middleware receives the request and a next handler, which continues the chain. Both swaps hinge on the call to that handler:

```python
def kiosk_middleware(request: APIRequest, call_next: CallNext) -> APIResponse[Any]:
    request = adjust_request(request)
    response = call_next(request)
    return choose_response(response)
```

In this Python example, `adjust_request` and `choose_response` are the aquarium's own helpers. The handler receives whichever request is forwarded, and the function returns either the handler's response or a replacement.